**Changing which workspaces a telemetry destination covers (Claude Platform on AWS)**

The permission for editing a telemetry destination's workspace list on Claude Platform on AWS depends on its **Workspaces** option. For an **All except** list, the change goes through `UpdateAccountTelemetryDestination`. When the option is **Selected**, workspaces can be added or dropped one at a time, and each call concerns the workspace in its path. Adding with `POST /v1/organizations/telemetry_destinations/{id}/workspaces/{workspace_id}` needs the IAM action `AddTelemetryDestinationWorkspace`, and sending `DELETE` to the same path needs `RemoveTelemetryDestinationWorkspace`.